**Q: I keep seeing "AGRI" next to a connector in the Claude marketplace. What is AGRI?**

AGRI is a cloud farm-management platform. According to the Claude marketplace listing for the agri-mcp.tcit.cl connector, agricultural operations across Latin America use it to centralize their records in one place. The areas it brings together are costs, labor tasks, harvest, irrigation, warehouse and payroll. Labor tasks are also called *faenas*. The platform and the connector are two different things: AGRI is the farm-management system itself, and agri-mcp.tcit.cl is the connector that lets Claude work inside a user's AGRI environment.